A two-person startup has no wish to run a database just to remember which Linear issue each Claude reply belongs to. Mei, the CTO, asks how a server could know where to post an answer that comes back later with only an identifier attached.

The bridge server in the Linear × Claude Managed Agents quickstart (anthropics/claude-quickstarts) keeps that information on the session itself. When it creates the Managed Agents session, it sets:

```
metadata: {linear_session_id, linear_org_id}
```

Later, Anthropic's idle webhook arrives carrying only the session ID. The bridge retrieves the session, reads those two keys back, and knows exactly where to reply. According to the quickstart's setup guide, `metadata` is the entire routing state, with nothing stored in the bridge itself, and this is what makes the bridge stateless. Mei needs no database and no mapping table.